**Using a new or edited skill without restarting Claude Code**

Someone writing a skill in `~/.claude/skills` or `.claude/skills` wants to try it in the session that is already open. From January 7, 2026, when Claude Code 2.1.0 shipped, skills created or changed in those directories were usable right away with no session restart. The feature behind this is called automatic skill hot-reload.

```
~/.claude/skills
.claude/skills
```